Custom Agent Skills can be set up by any of three routes. The first is to create the Skill in Claude Code. The second is to upload it through the Skills API. The third is to add it in the settings of claude.ai. A custom Skill is one that a developer authors, rather than one of Anthropic's pre-built Skills, and its purpose is to package domain expertise or organizational knowledge for Claude.